A developer writing onboarding notes for new teammates wants one command that gets them a plugin, even though their machines haven't yet registered the catalog it comes from. He would rather not list "add the catalog" and "install the plugin" as separate steps.

Claude Code 2.1.292 added a `--marketplace <source>` option to `claude plugin install`. A marketplace is where plugins are installed from, and `<source>` stands for the one to use. With the option, the command adds the marketplace if needed, then installs the plugin from it.

The shortcut doesn't bypass any controls. Adding the marketplace this way runs under the same policy checks as `claude plugin marketplace add`. His notes can therefore give a single `claude plugin install` command with `--marketplace <source>`, and it serves teammates whether or not they already have the marketplace.